Traditional maintenance is reactive: an alert that fires at 3 a.m. can be missed, and a ticket can sit in the backlog until someone picks it up. The alternative removes the person from the invocation path, so that a schedule, ticket, channel message or control-band breach calls Claude directly. Its actions are limited to gated routes, and its diagnosis goes back into the pipeline as a file named intent.md for people to triage and review. Anthropic's AI-native SDLC playbook describes this as Stage 6, Maintain.